Some tasks in a project call for a person's expertise, others suit AI capabilities, and others work best when both collaborate. The course "AI Fluency: Framework Foundations" on Claude Academy has learners record these choices in a project plan, then reread that plan, and adjust it if they wish, as the first step before starting execution with Claude. The AI Fluency Framework refers to these choices as delegation decisions.